**How headers are combined in the `anthropic` Python SDK 1.x**

A request made through the `anthropic` Python SDK can collect custom HTTP headers from four places: `default_headers`, `extra_headers`, `with_options(default_headers=...)` and the `ANTHROPIC_CUSTOM_HEADERS` environment variable. Starting with version 1.x, the SDK merges all four without regard to letter case. `X-Team`, `x-team` and `X-TEAM` count as one name. Most projects moving up from 0.x have nothing to edit because of this.

Two rules follow from the case-insensitive merge. First, when two entries share a name, the later one replaces the earlier one, whatever casing either uses. This applies to headers that the SDK sets on its own as well as to headers the application adds. Second, `omit`, the value that removes a header, finds its target by the same case-insensitive match. A header added as `X-Team` can be removed by omitting `x-team`.

One 0.x pattern does stop working. Some code wrote the same name in two casings so that both lines would be sent:

```python
default_headers = {"X-Team": "search", "x-team": "ranking"}
```

On 1.x the second entry overwrites the first, and only `ranking` is sent. When both values are needed, put them in a single comma-joined value:

```python
default_headers = {"X-Team": "search,ranking"}
```

If the code never relied on both lines being sent, a duplicate casing needs no upgrade fix.